The credential in hand narrows the choice of SDK client for Claude in Amazon Bedrock on `bedrock-mantle`. A bearer token allows the standard `Anthropic` client with its base URL overridden, and that route accepts no other form of authentication. Requests that need an AWS SigV4 signature rule the standard client out and call for the dedicated Bedrock Mantle client, which Python and TypeScript name `AnthropicBedrockMantle`. The TypeScript version:

```typescript
import { AnthropicBedrockMantle } from "@anthropic-ai/bedrock-sdk";

const client = new AnthropicBedrockMantle({
  awsRegion: "us-east-1"
});
```